A deputy general counsel spent months getting an AI policy approved last year. She wants to refresh it and fears that a drafting tool will throw out the negotiated wording and start over.

The policy-starter skill in the ai-governance-legal plugin of Anthropic's claude-for-legal repository decides this by checking one section of the practice profile, the file describing the team. That section is `## AI policy commitments`, which records what a prior or current policy already says. If it is populated, the skill tells Claude that the job is an update, not a new draft: treat the existing policy as the base and propose changes. If it is empty, the job is a first-cut draft.

Before running `/ai-governance-legal:policy-starter`, she can confirm that the section is filled in, in this file:

```
~/.claude/plugins/config/claude-for-legal/ai-governance-legal/CLAUDE.md
```